Putting a stored Claude Managed Agents agent to work on a repository, under a readable name, takes a session. The name is passed as `title` and the repository as an item in `resources`. Both belong in the same object that points to the agent and the environment, and the TypeScript method that accepts this object is the beta call `client.beta.sessions.create`.

```typescript
// agent and environment were created during setup
const session = await client.beta.sessions.create({
  agent: { type: "agent", id: agent.id, version: agent.version },
  environment_id: environment.id,
  async_tools: { type: "enabled" },
  title: "Code review session",
  resources: [
    {
      type: "github_repository",
      url: "https://github.com/owner/repo",
      mount_path: "/workspace/repo",
      authorization_token: process.env.GITHUB_TOKEN,
      checkout: { type: "branch", name: "main" },
    },
  ],
});
```